Inês runs customer support from Lisbon and is adapting a briefing agent that was set up for a reader in New York. She found one time zone setting and asks whether changing it is enough.

It is not, because the daily-brief quickstart in the `anthropics/claude-quickstarts` repository (a Claude Managed Agents scheduled deployment) names the zone twice in `agents/daily-brief/deployment.md`, for two different jobs. In the frontmatter, the schedule's `timezone` field sets when the run fires:

```yaml
  timezone: America/New_York
```

The message body, which is the first message of every run, separately tells the agent which zone to use for dates:

```text
The reader's time zone is America/New_York. Work out every date in that zone.
```

If Inês edits only the schedule's `timezone`, the firing time moves, but the message still tells the agent to work out dates in America/New_York. She needs to edit both lines.